**Second rebuild of our custom `tunnel-client` image. Can I push over the old tag? Also unsure what to use as the base.**

Choose a new tag for every build. The base is the published image at the digest you verified with cosign. For a Claude Enterprise MCP tunnel, run this from the directory with your Dockerfile and `forward-proxy-ca.crt`, the forward proxy's certificate authority (CA) certificate:

```bash
docker build --platform linux/amd64 --build-arg IMAGE=us-docker.pkg.dev/anthropic-public-registry/images/tunnel-client@<client-digest> \
  -t registry.example.corp/tunnel-client:<chart-version>-1 . &&
  docker push registry.example.corp/tunnel-client:<chart-version>-1
```

Replace `linux/amd64` with the platform of your nodes or host, `registry.example.corp` with your registry, and `<chart-version>-1` with the new tag. If your inspection choice also requires `tunnel-gateway`, run the same commands with that image name and `<gateway-digest>`.